# On-call shift log: a self-supplied certificate on an MCP tunnel

This fictional log follows one engineer's shift on a Claude Enterprise MCP tunnel, installed with Helm under the name `mcp-tunnel`. The team supplies its own server certificate for the tunnel's proxy.

**09:10.** One `tls handshake failed` line in the proxy log, written during a reconnect. A lone line at a reconnect is normal, so I took no action.

**11:40.** The message now appears with every request. Repetition changes the meaning: Anthropic is turning down the proxy's certificate.

**11:45.** Four causes to go through: a CA that isn't active on the tunnel, an underscore in the route name, an expired server certificate, or our own certificate failing a requirement. The CA is active, the route is `docs-mcp`, and the certificate hasn't expired.

**12:05.** Checked the server certificate, and it misses a requirement. The fix is to renew it with a certificate that passes.

**12:30.** While the renewal runs, I prepared an escalation in case the fix fails. Logs can hold sensitive data, so I reviewed the lines first. Our Anthropic account team would get the tunnel ID and domain, the failure time (11:40), the reviewed log lines, and the output of the tunnel client's `doctor` command:

```bash
kubectl -n mcp-tunnel exec <pod> -c tunnel-client -- \
  /tunnel-client doctor --config /etc/tunnel-client/config/tunnel-client-config.yaml
```

**13:15.** The renewed certificate is in place and the message has stopped, so nothing was sent.

Note for readers: a research preview tunnel in claude.ai can use these steps only on release 3.0.0 or later.